**Q: What does a null mean in a Slack channel's Claude Tag settings when I haven't asked for inherited values?**

It means the setting is not set at that level and is inherited. `BetaClaudeTagSettings` is the object that holds Claude Tag settings in the beta Claude Tag API. When it is read without `include_inherited`, a null marks a setting that is not set on the settings level being read. A null `model` on a channel, for example, says that the channel has no model set and inherits that setting. Null follows different rules with `include_inherited`: `model` is then null when no settings level sets it.